**My tool takes free-form HTTP headers as a `Map<String, String>`, and registering it blows up. Bug?**

*Anthropic Java SDK, beta messages. The class looks like this:*

```java
static class FetchPage {
    public String url;
    public Map<String, String> headers;
}
```

It is intended behavior. On the builder of the beta `MessageCreateParams` class, `addTool(FetchPage.class)` derives a JSON schema from your class and, by default, checks that schema locally. Anything the check doesn't allow produces an `IllegalArgumentException`. A `Map` field such as `headers` is one trigger, and a schema that uses `minimum` is another.

You can remove the disallowed construct from the class, or call `addTool(FetchPage.class, JsonSchemaLocalValidation.NO)`. The second option leaves the check for that tool to the Claude API.